PocketSmith Complete Access, a connector between Claude and the PocketSmith personal finance software, supports a group of tasks that its listing heads "Understand your money". A user can search, filter and categorize transactions using plain language. The user can also investigate patterns across all of their accounts, check balances, and review the categories, labels and saved searches kept in PocketSmith.